**Q: A teammate needs access to Claude in our Google Cloud project. Which IAM roles are the relevant ones?**

That depends on which of the two Google Cloud offerings your project uses. On Claude Models on Google Cloud (Anthropic managed), the Anthropic-operated Claude API reached through a Google Cloud project, access is controlled by Google Cloud IAM (Identity and Access Management) with three Claude-specific roles: `roles/claude.admin`, `roles/claude.user` and `roles/claude.viewer`.

Claude on Vertex AI, which Google operates, uses Google's own roles for Vertex AI instead. The difference doubles as a diagnostic. When your teammates' existing grants are `roles/claude.user` or one of the other two, that points to the Anthropic-managed offering, while Google's Vertex AI roles point to Vertex AI.